Customers of a bicycle shop often paste links into their messages to its support agent. Ingrid, the developer who looks after the agent, would like it to stop opening those pasted links, and she wonders whether the setting takes a list of exceptions.

Her agent is defined with the `anthropic_beta_agent` resource of the Anthropic Terraform provider. The attribute that applies is `tools.agent_toolset_20260401.configs.web_fetch.url_sources.user_input`, which sets whether URLs in the text of user messages may be fetched by the web_fetch tool. It accepts two settings only: "all" and "none". The default is "all", which is why pasted links are currently allowed, and Ingrid changes it to "none".

There is no list form here. The `only` and `except` lists belong to the neighbouring attributes, `client_tool_results` and `server_tool_results`, which govern URLs from tool results and keep their own default of "all".